The copy of `sec-default` built into Claude Code, the security mod for organizations, adds no chain on certain events when it is the only plugin hooking them. Those events are `env.get`, `command.describe`, `tool.describe`, `tool.offer`, `agent.offer`, `agent.report`, `attribution.text`, `prompt.section` and any `vcs` event other than `vcs.diff`. A `$.env.get` call, and the engine's own raises of the others, then get the engine's own answer, because the plugin would only pass the event on. `tool.judge` is not raised at all where only that copy's hook could run.